A tabletop game-master bot on Claude Opus 5.6 has functions for dice rolls and rule lookups. Its Python code posts the first item of every response to the players, which goes wrong whenever that item is reasoning or a function request instead of narration.

A Claude API response that combines thinking and tools can hold three kinds of content block: `thinking`, `tool_use` and `text`. Each has its own fields, so the code should loop over `response.content` and branch on the type:

```python
for block in response.content:
    match block.type:
        case "thinking":
            print(f"Thinking: {block.thinking}")
        case "tool_use":
            print(f"Tool call: {block.name}({block.input})")
        case "text":
            print(f"Response: {block.text}")
```

The thinking is in `block.thinking`, the tool call is described by `block.name` and `block.input`, and the reply is in `block.text`. On Claude 4.7 and later models, including Claude Opus 5.6, `block.thinking` is empty by default. Setting `thinking={"type": "adaptive", "display": "summarized"}` returns a summary.